# How to test the offline logic of a Claude orchestration mode in Python

Two parts of Anthropic's orchestration mode example for the Claude API (`claude-opus-5-6`) make no requests and can be checked with assertions. The mode is a session switch under which the model fans subtasks out to subagents through a Workflow tool.

## Subtask parsing

```python
def normalize_subtasks(raw) -> list[str]:
    if isinstance(raw, str):
        try:
            raw = json.loads(raw)
        except json.JSONDecodeError:
            raw = raw.splitlines() if "\n" in raw else [raw]
    if not isinstance(raw, list):
        return []
    return [task.strip() for task in raw if isinstance(task, str) and task.strip()]

assert normalize_subtasks([" a ", "", 7]) == ["a"]
assert normalize_subtasks('["a", "b"]') == ["a", "b"]
assert normalize_subtasks("a\nb") == ["a", "b"]
assert normalize_subtasks("audit logs") == ["audit logs"]
assert normalize_subtasks({"x": 1}) == []
```

These cases cover an array, a JSON-encoded array, newline-separated text, a lone string and a non-list. Blank and non-string items are discarded.

## Mode notices

```python
def set_mode(self, mode_on: bool) -> None:
    if mode_on == self.mode_on:
        return
    if not mode_on:
        if self._mode_announced:
            self._exit_pending = True
    else:
        self._exit_pending = False
    self.mode_on = mode_on
```

This `ModeAgent` method sends nothing. Notices go out with the next user turn as mid-conversation system messages (`"role": "system"` entries in `messages`, supported on some models and platforms). Three kinds exist: `MODE_ENTER`, the full text on entry; `MODE_REFRESH`, one line every `TURNS_BETWEEN_REFRESHERS` user turns while the mode is on; and `MODE_EXIT`, sent when it is turned off.

Cover these sequences:

1. Off before any announcement: `_exit_pending` stays `False`.
2. Announced, then off: `_exit_pending` becomes `True`, and `MODE_EXIT` accompanies the next turn.
3. Announced, off, then on before a turn: the exit is cancelled.
4. Entry text or refresher sent: the counter `_turns_since_reminder` resets to 0.